A patch that edits five locations can still count as a single change, while a patch with two edits addressing unrelated problems counts as a bundle. When iterating on a Claude-powered app against a fixed eval, the deciding question is whether every edit comes from one explanation of the failures, because the patch is kept or reverted as a unit. Bundling is reserved for a breadth pass over gaps individually too small to measure. Every other hill-climbing round follows the one-change rule.